**Q: My custom Agent Skill has four reference files of about 9 MB each. None is anywhere near 30 MB, so can I upload it to the Claude API?**

Not as it stands. The 30 MB maximum covers all files in the Skill combined, and four files at 9 MB add up to roughly 36 MB before counting `SKILL.md` or any scripts.

Zipping won't bring it within the limit. You can upload either a zip archive or individual files, but the size is measured uncompressed, so the figure that matters is the total of the extracted contents. Trim or remove resources until the whole bundle is under 30 MB, then upload it.